Who did the harassing decides how employer liability is analyzed: *Faragher/Ellerth* applies to a supervisor and *Vance v. Ball State University*, 570 U.S. 421 (2013), to a coworker, according to the claim-chart skill's templates in Anthropic's claude-for-legal repository. Employer liability is the fifth element. Before it come protected-class membership, unwelcome harassment, a basis in a protected characteristic, and severity or pervasiveness sufficient to alter employment conditions and create an abusive environment. This baseline, which controlling law overrides, covers Title VII hostile work environment under *Harris v. Forklift Systems, Inc.*, 510 U.S. 17 (1993).